`references/output.md` is the output contract of the `k12-lesson-differentiation` skill, which lives in Anthropic's k12-teacher-skills repository on GitHub and adapts an existing lesson into tiered versions. The skill loads this file at Step 5, before it makes any document, and does so on every path. Each rule in it is a hard requirement for the content of the skill's four documents. Appearance is outside its scope: how the documents look is decided by the path, through `rendering/claude-artifact.md` or `rendering/docx.md`.